**Q: Our custodian data sometimes has gaps in cost basis on older positions. I'm guessing the rebalance review in Claude for Financial Advisors estimates a reasonable number so the tax math still works?**

That guess is mistaken. The portfolio-rebalance-review skill, part of Anthropic's Claude for Financial Advisors plugin, rules out fabricating holdings, tax lots or cost basis. When a connected system doesn't confirm a figure, the skill instructs Claude to say so and to "never fill the gap with an invented number." For your older positions, Claude is directed to tell you that the cost basis wasn't confirmed rather than supply a plausible value. The same rule covers a holding or a tax lot that the connected systems can't confirm.